Two MCP servers may be connected while an agent in Claude Managed Agents should work with the capabilities of one or both. Since access is given to each server individually, the developer makes that decision once per server. The tool type that carries these grants is `mcp_toolset`. Whatever the granted servers expose becomes MCP tools for the agent, and Anthropic's orchestration layer is what executes them.